Five kinds of policy can be packaged together for @Claude, the agent that answers when tagged in a connected chat surface: rules for outbound network traffic, credentials for the session's tools, permissions on GitHub repositories, plugins, and an optional addendum of instructions for the system prompt. An administrator who wants those five defined in one named, reusable place puts them in an identity profile. The list comes from the `config-guide` skill in the `claude-tag-troubleshoot` plugin, part of the `anthropics/claude-tag-plugins` repository on GitHub.